# Troubleshooting: sign-in errors during remote Microsoft 365 connector setup

These four errors can appear while an administrator sets up the Anthropic-hosted (remote) Microsoft 365 connector for Claude Desktop on 3P. Setup involves two apps: Anthropic's multi-tenant connector app, which the tenant consents to once, and an app registration that you create in your own Microsoft Entra tenant.

**`AADSTS50011` redirect mismatch**
The redirect URI on your app registration is wrong in one of two ways. Either it is not exactly `http://127.0.0.1/callback`, or it was registered under *Web* when it belongs under *Mobile and desktop applications*. Re-check both the value and the platform, and correct whichever is off.

**`AADSTS50194` multi-tenant required**
The connector configuration has no Tenant ID. Add the Tenant ID to the configuration.

**`AADSTS65001` admin consent required**
A required admin consent step was skipped or left unfinished. One example is consenting Anthropic's connector app into the tenant. Complete admin consent. Tenant-wide consent to Anthropic's connector app approves every permission that the connector requests, including write scopes such as `Mail.Send`, so revoke the write scopes afterward if the connector should stay read-only or if only specific users should write.

**`Client application is not authorized for this resource`**
Anthropic's allowlist has not been updated yet. The fix is to wait for confirmation that the update is done.

A different symptom points away from this list. If the connection fails without ever showing a Microsoft sign-in page, or `main.log` shows `Unexpected content type: text/html`, consult the MCP server sign-in guidance for Claude Desktop on 3P instead.